The "Revoke an unused certificate" procedure, followed with an Owner, handles a certificate authority (CA) listed under **Certificates** on a Claude Enterprise MCP tunnel's page when nobody can account for it. It begins by ruling out an old CA that an install still serves. Should the CA remain unexplained after that check, also follow the response for a compromised MCP tunnel, whether or not the Owner has already revoked the CA.